**`additionalContext` and plain stdout in `UserPromptSubmit` hooks**

`additionalContext` is the JSON route by which a Claude Code `UserPromptSubmit` hook adds context, and it offers more control. The other route is stdout that Claude Code treats as plain text. Both work on exit code 0. Claude reads either one as a system reminder beginning with the hook's name. Neither leaves a visible transcript entry, so the debug log is where you confirm delivery.

```json
{
  "hookSpecificOutput": {
    "hookEventName": "UserPromptSubmit",
    "additionalContext": "My additional context here"
  }
}
```